A real-estate platform writes property listings with Claude Haiku 4.5 and counts on those listings being marked as AI-generated. During code review, someone notices the request still sets `top_k` to a custom value. The author argues it is harmless because `temperature` and `top_p` were already removed.

That reasoning doesn't hold for Anthropic's text watermark, the mark that text from supported Claude models carries. Setting any one of the sampling parameters `temperature`, `top_p`, or `top_k` to a non-default value is enough that the output might not carry the watermark. Removing two of the three leaves the risk in place, so `top_k` should come out of the request as well. Besides Claude Haiku 4.5, this condition applies to Claude Opus 4.6, Claude Sonnet 4.6, Claude Opus 4.5, Claude Sonnet 4.5, and Claude Opus 3 (model access on request).